Analyzing whole-exome data with nf-core/sarek 3.7.1 takes a BED file that lists the targeted regions, supplied through `--intervals`. It also takes a switch that is off unless set, because exome mode defaults to false. In the example from Anthropic's Bio-Research plugin, the relevant options look like this:

```bash
--wes --intervals /path/to/targets.bed \
--tools haplotypecaller,snpeff
```

The switch is `--wes`, and the intervals file is a requirement whenever it is used.